An IT helpdesk agent may inspect files on staging machines. To keep it from changing anything, the developer maintains a list of forbidden commands, and he keeps finding more to add.

When validating commands from Claude's bash tool (`bash_20250124`), where the application runs what Claude requests, invert that list. A blocklist lets through whatever its author failed to think of. An allowlist names the permitted commands and refuses the rest. A Python allowlist can be as small as this:

```python
ALLOWED_COMMANDS = {"ls", "cat", "echo", "pwd", "grep", "find", "wc", "head", "tail"}
```

The contents are his choice: the application determines which commands it accepts and which shell operators, such as pipes or redirection, it tolerates. Such a check catches obvious mistakes only, so the session should also run inside a container or virtual machine, which provides the real control.